**What product labels should my parser expect from Claude's remote compliance session endpoints?**

Responses from `/v1/compliance/apps/sessions/remote`, part of the Compliance API for Claude Enterprise organizations, identify the product in `product_surface`. Handle these values:

- `cowork_remote` marks Cowork sessions running in the cloud in Anthropic-managed environments. That includes sessions begun on claude.ai web or mobile and cloud runs of Cowork scheduled tasks.
- `claude_tag` marks Claude Tag sessions started in Slack, running in Anthropic-managed environments or on a self-hosted runner pool.
- `claude_projects` marks sessions in the new projects experience, meaning a project's conversation and its threads.

Remote Cowork coverage is stable, whereas Claude Tag and the new projects experience are covered in beta.